`mount_path` and `authorization_token` are two fields of the `github_repository` resource in Claude Managed Agents (beta). The first is optional and falls back to `/workspace/<repo-name>`. The second must have access to the repository when it is private, following the personal access token flow used by every repository mount. Java and PHP call them `mountPath` and `authorizationToken`, while C# and Go use `MountPath` and `AuthorizationToken`. This Python resource omits the path, so it mounts at `/workspace/repo`:

```python
{
    "type": "github_repository",
    "url": "https://github.com/org/repo",
    "authorization_token": "ghp_your_github_token",
}
```